Zapier's Design teams use Claude artifacts to prototype rapidly while they are interviewing customers. According to Anthropic's Claude Enterprise case study on Zapier, this lets them show design concepts in real time that would normally take weeks to develop. Potential users can give feedback immediately, and the designers can iterate during the same conversation.